A hobbyist named Tomasz is writing his own desktop chat application. He connected it to a home-automation server, added a new action on the server, and waited for his app to hear about it. Nothing arrived, although ordinary requests worked fine.

His app is a Model Context Protocol (MCP) client, and in MCP protocol version `2026-07-28` change notifications are opt-in. Being connected is not enough. The client has to open a long-lived `subscriptions/listen` stream and name the notification types it wants to receive. The server delivers matching notifications on that stream, as JSON-RPC 2.0 messages that expect no response.

For tool changes, Tomasz first checks that the server advertises `"tools": {"listChanged": true}` in its capabilities. He then requests the `toolsListChanged` filter in `subscriptions/listen`, and his app receives `notifications/tools/list_changed` when the tool list changes.